Data retention is the first thing to review before you create a linked cloud account, a cloud account that you prove to Anthropic you administer so that your programs can apply to Claude usage there. Contact your Anthropic account team first if the account already has zero data retention (ZDR), if it has a data retention exemption, or if you offer ZDR to end customers. The setup itself opens with a step to check for reasons to wait.